**Q: I'm new to the Anthropic Go SDK. Where do I find the file operations, and what can I do with them?**

The beta Files API in anthropic-sdk-go hangs off `client.Beta.Files`. It offers five methods: `Upload` sends a file, `List` returns your files, `GetMetadata` describes one file, `Download` fetches a file's content, and `Delete` removes a file. All five follow the same Go convention. The first argument is a `context.Context`, and the call returns two values, a result and an `error`, so check the error before you use the result.

```go
page, err := client.Beta.Files.List(ctx, anthropic.BetaFileListParams{})
if err != nil {
	return err
}
_ = page
```

Note the `Beta` segment in the call chain: these are the beta methods, and their parameter types carry the `Beta` prefix too.